**Built-in browser compared with Claude in Chrome**

The built-in browser, which comes with Claude Desktop, is best for work you want to hand off. It needs no setup and uses accounts you sign in to there or import. Claude in Chrome is an extension that lets Claude work in your own Chrome browser. It's best for a page you already have open, uses the accounts you're already signed in to, and requires installing the extension.